# Questions and answers: research and quality checks in /draft-response

The `/draft-response` skill of Anthropic's customer-support plugin tells Claude to gather background before drafting a customer reply and to verify the draft before presenting it. The skill names tools with placeholders prefixed by `~~`.

**What does the skill say about past conversations?** Research in `~~email` covers previous correspondence with the customer on the topic, any commitments or timelines previously shared, and the tone and style of the thread. The quality checks then require accurate references to previous conversations and a tone that matches the situation and relationship.

**May the draft mention the roadmap?** Claude draws product roadmap information from `~~knowledge base` if it is shareable, along with official documentation and policy or process documentation. A later check confirms that the draft holds no roadmap details that shouldn't be shared externally.

**What about promises?** The checklist rules out commitments beyond what is authorized and asks for clear next steps and ownership. Internal background comes from `~~chat`, which is searched for discussions about the customer or topic, guidance from product, engineering or leadership, and the handling of similar situations.

**Are a CRM and a ticketing tool required?** Both are marked "if connected". A connected `~~CRM` is consulted for account details and plan level, contact information and key stakeholders, and previous escalations or sensitive issues. A connected `~~support platform` is consulted for related tickets and their resolution, known issues or workarounds, and SLA status and response time commitments.

**Which checks concern the reader and the medium?** There are two. The draft should fit the stakeholder level, which the skill explains as "not too technical for executives, not too vague for engineers". Its length should fit the channel, with chat replies kept shorter and emails made fuller.